**We deploy managed settings for Claude Code. If a developer installs a third-party mod, can it approve something our deny rules forbid?**

By default, no. Managed settings cause Claude Code's built-in guard to load by default, as do a `managed-mcp.json` file or a Team or Enterprise `/login` used as the session's credential. With the guard loaded, a mod that isn't your organization's can approve Claude's call through the `tool.check` event, yet a call refused by a deny rule remains refused.

Hook blocks hold too. When a `PreToolUse` hook, a shell command that runs before the permission prompt, has blocked a call, the block stands no matter which settings file defines the hook. All of this concerns calls that Claude makes. Permission rules shouldn't be counted on to stop a tool call that a mod makes itself.